**I assumed we'd have to tag @Claude on every new escalation to get a severity on it. Is that right?**

No. You send Claude Tag the triage instruction a single time, in your escalations channel. After that, Claude sets a severity and an owner on every new escalation, replying in that escalation's own thread, whether or not anyone tags it. This relies on proactive replies being on for the channel, with your ticketing tool connected and triage given to Claude Tag as a standing responsibility. Tagging on each escalation is needed only if someone turns the Respond automatically setting off, in which case Claude sees an escalation only when it is tagged in that thread.